**Options that are shown but not ranked**

Some options appear in a trade study from the claude-for-manufacturing plugin without a rank. The `trade-study-report` skill presents them as unevaluated, leaves them out of the ranking, and tells the reader about the exclusion instead of omitting them quietly. This applies to design variants that failed to rebuild and to those that were skipped. In the plugin's variant manifest contract, those rows are the ones whose `status` is `regeneration_failed` or `skipped`.